**`ANTHROPIC_DEFAULT_OPUS_MODEL` and data retention**

`ANTHROPIC_DEFAULT_OPUS_MODEL` is the environment variable to set when Claude Code should stay on Opus 5.5. Version 2.1.354, released December 21, 2026, changed the default Opus to a model that requires data retention. The release stated one exception, for an organization that is confirmed for zero data retention with that model. The release notes named this variable as the way to keep Opus 5.5 in place of the new default.